According to its listing in the Claude Marketplace, the Krisp plugin connects a user's meeting history to AI tools. The stated aim is that three kinds of information become easy to find and use: past decisions, action items and conversation context. This description of the benefit comes from the listing itself.